**Readiness checklist for a Zoom Meeting SDK project on Linux**

This checklist draws on the Linux Meeting SDK guide in the Zoom plugin for Claude. It covers the environment, the file layout and the initialization code.

**Environment**
- A Zoom app exists with Meeting SDK credentials, a Client ID and a Secret.
- The platform is Docker, which the guide recommends, or Linux on Ubuntu 22+ or CentOS 8/9.
- The toolchain has cmake, gcc and g++.
- GLib 2.0, libcurl and pthread are available.
- A JWT token can be produced, and the guide refers to the zoom-oauth skill for that.

**Files in the demo project**
- The contents of the SDK's `h/` folder are in `demo/include/h/`.
- The `lib*.so` files and the `qt_libs` folder are in `demo/lib/zoom_meeting_sdk/`.
- The translation JSON file is in `demo/lib/zoom_meeting_sdk/json/`.
- The required symlink has been made inside `demo/lib/zoom_meeting_sdk/` with `ln -s libmeetingsdk.so libmeetingsdk.so.1`.

**Initialization code**
- The file includes `zoom_sdk.h` and uses `USING_ZOOM_SDK_NAMESPACE`.
- An `InitParam` is filled. The guide's example gives both `strWebDomain` and `strSupportUrl` the value "https://zoom.us", sets `emLanguageID` to `LANGUAGE_English`, and turns on `enableLogByDefault` and `enableGenerateDump`.
- The result of `InitSDK` is stored as an `SDKError` and tested, as in the example:

```cpp
err = InitSDK(initParam);
if (err != SDKERR_SUCCESS) {
    std::cerr << "Init meetingSdk:error" << std::endl;
}
```